**Anthropic's recommendations for addressing AI skepticism in retail**

Anthropic's Enterprise AI Transformation Guide for Retail recommends several responses to employee skepticism about AI. Retailers should acknowledge past technology disappointments rather than ignore them, and commit to measuring actual impact on customer experience and sales, not just technical metrics. They should establish clear mechanisms for employees to give feedback and influence implementation, commit to sunsetting AI applications that don't deliver on their value proposition, and emphasize that AI enhances human creativity in merchandising and marketing rather than replacing it.